A substantive rule in a draft AI usage policy that cannot be traced to a cited source must be labeled `[review — adapted, no direct source]`, so that it does not pass as borrowed from a published model policy. Traceable or flagged are the only two options. This is how policy-starter, a skill in the ai-governance-legal plugin from Anthropic's claude-for-legal repository, tells Claude to avoid inventing policy language.